**Q: A colleague set up our OpenTelemetry export from the Claude API a while ago and left me only an ID. Is there one call that shows how it's configured and whether anything has been arriving?**

Yes, the retrieve call covers both. In the Claude API's beta Telemetry Destinations endpoints, a registered OpenTelemetry destination is read by its ID:

```
GET /v1/organizations/telemetry_destinations/{destination_id}
```

The response gives three things: the destination's configuration, its state, and its most recent delivery results. The state says whether the destination is enabled or disabled, meaning whether it receives deliveries. Read the delivery results knowing that the recorded values can lag behind the latest deliveries.